`usage.output_tokens` and the thinking `display` value work independently on the Claude API. The first is the output count billed for a response, and it includes the full thinking, meaning all of the reasoning Claude did before answering. The second determines how much of that reasoning is shown. Every `display` value leads to the same bill, so a count of the visible text will not match `usage.output_tokens` when thinking is involved.